The header families `anthropic-ratelimit-tokens-*`, `anthropic-ratelimit-input-tokens-*` and `anthropic-ratelimit-output-tokens-*` are Anthropic's standard rate limit headers, each ending in `-limit`, `-remaining` or `-reset`. Claude in Microsoft Foundry includes none of them in its responses. It signals an exceeded rate limit with the error `429 Too Many Requests`, and you manage rate limiting through Azure's monitoring tools.